**"I can't add anyone to my project"**

A curriculum designer at a training company reports that she can no longer hand her Claude.ai project to a new colleague, though it worked last month. Her administrator, Tomás, suspects that an organization-level switch changed. The relevant switch is the Claude.ai project sharing setting, which decides whether members can share projects with new recipients, meaning people, groups, or the whole organization.

Tomás can check its history with the Claude Compliance API. He calls `GET /v1/compliance/activities`, finds `ClaudeOrganizationSettingsUpdated` activities, and scans each `updates` array for the `ClaudeAIProjectSharingEnabled` entry, whose type is `claude_ai_project_sharing_enabled`:

```json
{
  "type": "claude_ai_project_sharing_enabled",
  "previous_value": true,
  "current_value": false
}
```

Both values are optional booleans or null. He keeps paging until `has_more` is `false`, because a page can be short while more activities remain.